Kofi maintains a hand-written HTTP wrapper that talks to `https://api.anthropic.com`. His company is moving its Claude traffic to a Google Cloud project, and he needs to know what must change in each request.

A request to Claude Models on Google Cloud (Anthropic managed) differs from a Claude API request in three ways:

- **Base URL:** a URL scoped to the Google Cloud project takes the place of `https://api.anthropic.com`.
- **Authentication:** the request carries an `Authorization: Bearer` header with a Google access token. He must not send an `x-api-key` header.
- **Workspace:** the workspace ID goes inside the URL. He must not send an `anthropic-workspace-id` header.

In Python, Kofi can drop the manual work. The Anthropic SDK's `AnthropicGoogleCloud` client takes care of all three differences, which is why swapping the import and the client is enough to move a supported sample over.